**Q: What are the actual names I should search for? I only know it as "that thing that fences in Claude's internet access."**

The feature is called web domain restrictions, and four identifiers cover it. Two are the Claude tools it applies to: `web_search` and `web_fetch`. The other two are the fields that express the restriction:

- `allowed_domains` names the only hosts the tool can reach.
- `blocked_domains` names hosts the tool can never reach.

Those field names are shared across APIs. A Messages API request sets them on the tool itself. Managed Agents, which is in Beta and requires the `managed-agents-2026-04-01` header, sets them on the `web_search` and `web_fetch` entries of the agent toolset, where each tool carries its own list.